A team runs a recipe-scaling app whose backend is spread over Cloud Run and a few Compute Engine machines. Each piece calls the Claude API, and the developers are tired of copying one long-lived key into every deployment. They ask whether Google Cloud can vouch for these workloads by itself.

It can, through Workload Identity Federation (WIF), in which a workload trades an identity token from its own cloud for a short-lived Claude API access token. Any Google Cloud compute environment that can reach the instance metadata server can request a Google-signed identity token for its attached service account. That covers Cloud Run, Cloud Functions, App Engine, Compute Engine (GCE), and Google Kubernetes Engine (GKE) with Workload Identity.

The recipe team attaches a user-managed Google service account to each workload. The code then fetches an identity token from the metadata server and exchanges it for Claude API access.